Claude Enterprise and Claude Console organizations gained a way to manage their IP allowlist (the organization's list of permitted IP addresses) with the Admin API, according to an Anthropic changelog entry dated Dec 9, 2026. That entry carried a Beta label and listed Enterprise and API as the account types it applied to. The feature it announced as available in beta is called the IP Allowlist API.